Every quarter, platform engineer Ingrid pastes the same long list of delegation steps into Claude Code. The job has grown so large that a single conversation struggles to keep track of all the helpers, and she has no written record of how the work was divided last time.

Both complaints point to a dynamic workflow, a JavaScript script that Claude writes and a runtime executes to orchestrate many subagents. It is the right choice when a task needs more agents than one conversation can coordinate. It is also the right choice when you want the orchestration codified as a script you can read and rerun. Either reason is enough, and Ingrid has both.

She describes the task and asks Claude for a workflow in her prompt. On the Pro plan, she needs to enable the Dynamic workflows row in `/config` beforehand.